A planetarium kiosk answers visitors' astronomy questions with Claude Haiku 5.5. Its developer gave the model a stronger one to ask for help, wrote nothing about it in the system prompt, and now sees a higher bill with the same answers.

Adding the advisor tool, a beta feature, doesn't guarantee that the working model (the executor) uses it, and an advisor helps only when consulted. Anthropic ran Claude Haiku 5.5 at `medium` effort and Claude Sonnet 5.5 at `high`, each model's default, with a Claude Opus 5.5 advisor on GPQA Diamond. No system prompt asked for consultations. They consulted on none of the 198 questions, in two runs each, yet cost 12% and 25% more per question, with scores within run-to-run noise.

The developer should measure the kiosk's consult rate, try a system prompt that asks for consultations, and measure again.